**Separate homes for finance and sales material**

Finance content and sales content serve different requests, so an Agent Skill does better to store them as `reference/finance.md` and `reference/sales.md` than as `docs/file1.md` and `docs/file2.md`. After arranging files by domain or by feature, the author tries real requests and verifies that Claude finds its way through the layout. These paired practices are called organizing for discovery and testing file access patterns.